After a large reorganization of her team's repository, Ingrid notices that the instructions she wrote for Claude point to folders that moved and to build commands that no longer exist. Two instruction files also seem to disagree. She has been hunting for these problems by reading every file herself.

Claude Code has an audit for this job, added in version 2.1.283 on September 25, 2026. It checks CLAUDE.md files, skills, agents and commands for prompting patterns written for older models:

```
/doctor prompt-audit
```

`/checkup prompt-audit` runs it too. The same release improved `prompt-audit` on Claude Code configuration: stale paths, stale commands and contradicting instruction files led the report, so Ingrid's three problems come first. Thinking keywords that Claude Code documents were kept as well.